**When does coding begin in the Feature Development Plugin?**

A user who wants to confirm the plan before a feature is built gets that checkpoint partway through a seven-phase workflow. Discovery, codebase exploration, clarifying questions and architecture design come first, and implementation does not start until the user has explicitly approved it. This pause opens Phase 5 (Implementation) of the `/feature-dev` command, which ships in feature-dev, Anthropic's Feature Development Plugin in the claude-plugins-official repository.